**Reporting fractions of an operation in MCP**

Values of 0.2, 0.6 and 1.0 out of 1.0 are a valid way for a server to describe an advancing operation in the Model Context Protocol (MCP), version 2026-07-28. Whole numbers such as 50 out of 100 work as well. Fractions are allowed because floating point MAY be used for two fields of the `notifications/progress` message, namely `progress` and `total`.

```json
{
  "jsonrpc": "2.0",
  "method": "notifications/progress",
  "params": {"progressToken": "abc123", "progress": 0.6, "total": 1.0}
}
```